**Q: My array reads user, assistant, effort-only system message, user. Which reply is the first to run at the new level?**

The reply to that last `user` turn, provided it contains new input. Per-message effort, a Claude API beta enabled by the `mid-conversation-output-config-2026-07-01` header on supported models such as Claude Opus 5.6, decides the starting point from where the `system` message sits. When it follows an `assistant` turn, the level waits for the next `user` turn with new input.

```python
messages = [
    {"role": "user", "content": "List three risks of this launch."},
    {"role": "assistant", "content": "Load, billing bugs, support volume."},
    {"role": "system", "content": [], "output_config": {"effort": "low"}},
    {"role": "user", "content": "Which is the biggest?"},
]
```

Claude answers "Which is the biggest?" at `low`. A final turn holding only `tool_result` blocks wouldn't qualify as new input.